The organization-wide data export on Claude Team and Enterprise plans covers all of an organization's conversations, and the Primary Owner is the role that can run it. Each organization has one Primary Owner, usually whoever set up the account. The export is available on both plans. It is one of the few routes that reach conversation content, because Owners and Admins can't browse staff conversations in the Claude app.